**Worked Example: Correcting an Encounter Endpoint**

A developer's FHIR R4 server has two faults: it rejects any Encounter that lacks `subject` or `period`, and it expects `class` in the wrong shape. The fhir-developer skill in Anthropic's Claude for Healthcare plugin addresses both.

*Fault one: too many required fields.* Cardinality states how many times an element may appear. Both `subject` and `period` have cardinality 0..1, so they are optional, and the skill calls requiring them a common mistake. Only `status` and `class` are mandatory on an Encounter, so the developer removes the two extra checks.

*Fault two: the shape of `class`.* The server expected a CodeableConcept, the wrapped form used by `Observation.code` and `Condition.code`, as in `{"coding": [{"system": "http://loinc.org", "code": "8480-6"}], "text": "Systolic BP"}`. The skill flags this as another frequent error, because `Encounter.class` is a direct Coding:

```json
{"system": "http://terminology.hl7.org/CodeSystem/v3-ActCode", "code": "AMB"}
```

Here `v3-ActCode` is one of four HL7 code systems that the skill lists under `http://terminology.hl7.org/CodeSystem/`. The others are `observation-category`, `condition-clinical` and `condition-ver-status`.

*Neighboring data types.* While checking shapes, the developer confirms two more patterns. A Reference points to another resource with a `ResourceType/id` value and a `display` label, and an Identifier pairs a `system` URL with a `value`:

```json
{"reference": "Patient/123", "display": "John Smith"}
```

```json
{"system": "http://hospital.example.org/mrn", "value": "12345"}
```

*Error bodies.* The skill wants every error returned as an OperationOutcome, a resource whose `issue` array holds entries with `severity`, `code` and `diagnostics`:

```json
{
  "resourceType": "OperationOutcome",
  "issue": [{"severity": "error", "code": "not-found", "diagnostics": "Patient/123 not found"}]
}
```